A developer building a sports nutrition app sends Claude a prompt that opens with "What should this person eat?" He expects a full day of meals suited to an athlete, but the line says none of that.

This is the weak prompt in the meal-plan example from the Claude Academy course "Claude with Amazon Bedrock," which illustrates clear and direct prompting. The technique asks for simple, unambiguous wording in the first line, phrased as an instruction with an action verb at the front. The improved version is:

```
Generate a one-day meal plan for an athlete that meets their dietary restrictions.
```

The question has become an instruction led by "Generate." Where the original left Claude to guess, the new line names the meal plan, its one-day span, the athlete and the dietary restrictions.